**Glossary: seven eval defects that can point a comparison the wrong way**

An eval runs test cases against an application built on the Claude API and grades the outputs so that models, prompts or configurations can be compared. An audit of an eval sorts its findings by their effect on the conclusion. The seven defects below form the top level, because each is likely to make the numbers actively misleading. Issues that add noise or limit generality, but do not flip a conclusion, rank beneath them.

**Infrastructure errors scored as failures.** A run that broke in the scaffolding is counted as a wrong answer from the system under test.

**"No answer" conflated with "negative".** A missing response and a negative response receive the same treatment.

**Reachable ground truth.** The system being tested can get at the expected answers.

**Gold derived from a model under comparison.** The reference ("gold") answers came from one of the models being ranked.

**A split selected by score.** The train cases were picked by baseline score instead of at random. Low-scoring cases improve on a re-run by chance alone, so train shows a gain while the held-out set stays flat. Re-drawing the split is a small fix.

**A noise floor larger than the effect sought.** The noise floor is the half-width of the paired-difference 95% confidence interval. For a pass rate over n cases and R repetitions it is roughly `1/sqrt(n·R)`, or about ±14 points at 25 cases × 2 reps, which is too coarse to show a smaller improvement.

**A non-deterministic judge.** The judge, the model that grades outputs, can score the same output differently from one run to the next. It sounds like mere noise, but it ranks with the misleading defects.